Whether a connector to a computerized maintenance management system (CMMS) may close or update work orders is unconfirmed, and Limble's write scope is not public, according to Anthropic's Claude for Manufacturing plugin. Consequently Claude does not update tickets automatically after diagnosing a breakdown. It hands the technician a draft to apply, treats the diagnosis as advice from start to finish, and writes to no system. The skill that operates under this limit is `breakdown-to-next-report`.